Before writing a report on delivery times, a logistics analyst wants to know how big a shipments table is, how it is partitioned, and whether it is really a view over something else. In the BigQuery REST API, one request answers all of that:

```
GET /projects/{p}/datasets/{d}/tables/{t}
```

According to the endpoint reference in the bigquery plugin's bigquery-api skill (anthropics/claude-tag-plugins), the response holds the table's full metadata: `schema`, `numRows`, `numBytes`, `timePartitioning`, `rangePartitioning`, `clustering`, `type`, `view.query`, `materializedView.query` and `externalDataConfiguration`. Row count and size come from `numRows` and `numBytes`, and the SQL behind a view or materialized view sits in `view.query` or `materializedView.query`. When the analyst needs less than the whole response, the `selectedFields` parameter trims it.